The infrastructure lead for a language-exchange marketplace keeps a saved snippet that she pastes whenever she manages her Claude organization from a terminal. Next on her list is work on organization webhooks, and she plans to paste the same thing.

The snippet centers on the usual admin sign-in of the `ant` CLI:

```bash
ant auth login --profile admin --admin
```

This adds the `org:admin` scope, requires the admin role, and serves organization commands such as `ant organization:users list`, which lists the organization's members.

Organization webhooks are an exception. They don't use this sign-in and need a different way of signing in, which Claude Platform documents under the title "Sign in for organization webhooks". She follows that procedure for the webhook work and keeps her snippet for tasks like the member list.